`display:` and `display_` name the same option in Ruby code for the Claude Messages API: the `thinking` field that sets which text thinking blocks hold. The spelling depends on how the parameter is built. A plain hash takes `display:`, while the typed Ruby class spells it `display_`. As a plain hash, the `thinking` value looks like this:

```ruby
{type: "adaptive", display: "summarized"}
```